Every few weeks a research associate receives another paired RNA and surface protein dataset, and she is tired of rerunning the same notebook cells by hand.

The totalVI reference in the scvi-tools skill of Anthropic's Bio-Research plugin wraps the whole CITE-seq analysis in one function, `analyze_citeseq(adata_rna, adata_protein, batch_key=None, n_top_genes=4000, n_latent=20)`. It takes two AnnData objects, one for RNA and one for protein, and both must be raw counts. `batch_key` is an optional batch column in `obs`, `n_top_genes` sets how many highly variable genes to keep, and `n_latent` sets the latent dimensions. It returns a tuple of the processed AnnData and the trained totalVI model, which jointly models both modalities:

```python
adata, model = analyze_citeseq(
    adata_rna,
    adata_protein,
    batch_key="batch"
)
```

This call leaves the defaults of 4000 genes and 20 latent dimensions in place.